**Claude API model list for browser use**

The Claude API offers the browser use tool (`browser_toolset_20260801`) through the Messages API on Claude Fable 5.2, Mythos 5.2, Fable 5.1, Mythos 5.1, Fable 5, Mythos 5, Opus 5.6, Opus 5.5, Opus 5, Opus 4.8, Sonnet 5.6, Sonnet 5.5, Sonnet 5 and Haiku 5.5. An identical list applies on Claude Models on Google Cloud, in both the Anthropic managed and Google managed forms, and on Microsoft Foundry when hosted on Anthropic.